**QTc >480 ms and LVEF decline as protocol thresholds**

QTc >480 ms, or an increase >60 ms from baseline, is offered as an example of a threshold for concern about QTc (corrected QT interval) prolongation. A protocol that needs ECG monitoring pairs such a threshold with a 12-lead ECG and a stated formula, Fridericia or Bazett. Heart function, where it must be assessed, is tracked as left ventricular ejection fraction (LVEF) by echocardiogram or MUGA scan, with a defined drop that triggers dose modification or discontinuation. This guidance comes from the clinical-trial-protocol skill in Anthropic's anthropics/healthcare repository, for Section 8.2 of the protocols it generates.